`send(event, signal)` wraps `sessions.events.send` in the Claude Managed Agents (beta) TypeScript reference custom tool loop, where `sessions` is `client.withOptions({ maxRetries: 10 }).beta.sessions`. Its error handling:

```typescript
if (signal.aborted || !(error instanceof Anthropic.APIError)) throw error;
const status = error.status ?? 500;
if (status === 401 || status === 403) throw error;
if (status < 500 && ![408, 409, 429].includes(status)) {
  console.log(`Send refused, so dropping it: ${error}`);
  return;
}
await sleep(10_000, undefined, { signal });
```

Statuses 408, 409, 429, 5xx or a missing status retry every 10 seconds without limit. Other refusals below 500, an archived session for example, are logged and dropped.